Braintrust, LangSmith, and Raindrop are partner platforms centered on agents, and each can receive OpenTelemetry traces from the Claude API and the Anthropic SDK. Braintrust is an active observability platform for agents. LangSmith is an agent engineering platform. Raindrop provides agent monitoring and simulations. The traces they receive can include Claude Managed Agents sessions and tool uses as well as Messages API requests, with each step recorded as a span.